A lone security engineer at a logistics company wants fewer bogus bug reports, so she considers telling her scanning agent to report only the flaws it has confirmed itself. Anthropic's guide "Using LLMs to secure source code" (May 27, 2026), written for work with Claude Opus, advises keeping the two jobs apart. Discovery, the step where models look for vulnerabilities, optimizes for recall: it should find as many as possible, even unlikely ones. Verification optimizes for precision: it excludes findings that are not actually exploitable.

Anthropic says it learned this the hard way. When it asked discovery agents to also verify their findings, they self-censored and filtered out true positives that a separate verification step would have confirmed. Her better design lets one agent report broadly and gives the filtering to a later step.